A server author has a habit of asking the client a question from whichever handler happens to need one, no matter what kind of request came in. While preparing an upgrade, he wonders whether that freedom survives.

It does not survive in full. Model Context Protocol (MCP) proposal SEP-2322, "Multi Round-Trip Requests" (created 2026-02-03, status Final), specifies the subset of client requests on which a server can send a server-initiated request, such as an elicitation request for more information or a sampling request. That scope is narrower than what the MCP spec allowed at the time, and the narrowing is a breaking change in its own right, separate from the change in how the requests are sent. He should list every handler that sends a server-initiated request and check each against the current MCP specification and its changelog, which carry the authoritative requirements.